**Q: Our Microsoft Foundry clients pass through the company gateway fine, but a freshly updated `ant` CLI gets 401 through that gateway. Why the split?**

Check which header your gateway reads. Claude SDK and `ant` releases that send API version `2026-10-21` by default put the API key in `Authorization: Bearer`. Microsoft Foundry clients are the exception and do not do this. A proxy or gateway that reads only `X-Api-Key` misses the key from those SDK and `ant` releases, and the result is 401 `authentication_error`. That would explain why only the updated CLI fails. The fix is on the gateway: change it to read the `Authorization` header. Retrying will not help, because a 401 is not retryable.